Students who want to understand a homework problem, and not only check whether their answer is right, can have Solvely take them through the solution one step after another, much as a tutor does. Anthropic's case study of Solvely.ai, which uses Claude to power this learning companion, gives the name of the feature as "Study Mode."